The Recon Agent is Outtake's autonomous cyber investigator, built on Claude. As Anthropic's July 2026 article describes it, the agent investigates the full network behind an impersonation instead of only taking down, for example, a cloned login page. It gathers and classifies evidence from the impersonation event, follows those leads to connected infrastructure, and maps the adversarial network in a graph. Its final step is a report containing an explanation of the investigation process, a profile of the threat actor, and a reconstructed timeline of what the attacker did.